**`<thinking>` and `<answer>` tags with chain of thought prompting**

XML tags such as `<thinking>` and `<answer>` can be combined with chain of thought prompting, in which Claude explains its thinking step by step, so that the reasoning is shown. The advice comes from a reference answer in the evaluation set of the July 2024 Claude Cookbook guide "Retrieval augmented generation" and was written for Claude 3-era models. Its example prompt is:

```
Before answering, explain your reasoning step-by-step in <thinking> tags
```